Three months after a deal review, a portfolio manager asks where a revenue figure in a peer spreadsheet came from, and nobody can say. The comps-analysis skill in Anthropic's financial-services repository guards against this by requiring a cell comment on every hard-coded input. Sourced data gets an exact citation, such as "Q4 2024 10-K filing, page 42, line item 'Total Revenue'" or "Bloomberg Terminal - MSFT Equity DES, accessed 2024-10-02". An assumption gets its reasoning, such as "Assumed 15% EBITDA margin based on peer median, company does not disclose". Where possible, the cell also links to the SEC filing, data source or report. To add a comment, right-click the cell and choose Insert Comment; Link adds the URL. The skill's stated reason is that this enables audit trails, data verification, assumption transparency and future updates.